**claude.ai sync: account skills in Claude Code**

"claude.ai sync" is the label under which Claude Code lists skills (specialized knowledge and workflows) that come from your Claude account. To see them, run:

```
/skills
```

The list covers skills enabled in your Claude settings, including those you created or turned on and those an owner provisioned for your organization. They load in the terminal when you sign in with the same Claude account, on Claude Code v2.1.273 or later. Skills don't sync when Claude Code is signed in with an API key or runs on a cloud provider such as Amazon Bedrock.